To decide where an instruction for Claude Code belongs, ask whether it concerns reviews alone. An instruction about what to flag on a pull request, how severely to rate it, or what to leave alone changes review behavior, so it goes in `REVIEW.md`, the review-only file for Code Review. General context about the project goes in `CLAUDE.md`, which is read for all tasks, reviews among them.